**Q: If I start using Claude Cowork for an internal Q&A agent, does it just get access to all our systems automatically?**

No. In Claude Cowork you add a connector, which is the link between Claude and one of your tools, for each tool you want Claude to use. You control the permissions and access Claude has to those systems.

For an internal "Ask the Company" agent that answers engineers' questions, you would add connectors one at a time: the Atlassian connector for Confluence, the GitHub connector for code, and the Snowflake connector if you want warehouse queries. Connecting tools is worth the setup because Claude is more powerful when it works directly with your systems.